**Q: Okay, everything is set up for my LangChain XML agent with Claude, executor included. How do I send it a question and get only the answer back?**

Call `invoke` on the `AgentExecutor` object with a dictionary holding two keys, then read the `output` key of the result. The Claude Cookbook's Python tutorial "Claude RAG agents with LangChain v1" (March 14, 2024, langchain 0.1.11) runs its agent like this:

```python
user_msg = "can you tell me about llama 2?"
out = agent_executor.invoke({"input": user_msg, "chat_history": ""})
print(out["output"])
```

The `input` key carries the user's text. The `chat_history` key holds the previous conversation and is an empty string in this call. The agent's answer is in `out["output"]`.